`OTEL_LOGS_EXPORTER` is the environment variable that governs event export in Claude Code's OpenTelemetry support. Once it is configured, Claude Code sends its events, such as `claude_code.user_prompt`, through the OpenTelemetry logs/events protocol. The options are `otlp`, `console` and `none`, and telemetry itself is enabled with `CLAUDE_CODE_ENABLE_TELEMETRY=1`.

```bash
export CLAUDE_CODE_ENABLE_TELEMETRY=1
export OTEL_LOGS_EXPORTER=otlp          # Options: otlp, console, none
```